Customers of an online wine shop chat back and forth with a pairing advisor, and every turn resends the whole conversation. The developer wants the simplest way to stop paying full price for that history.

Automatic caching is the default choice for multi-turn conversations on the Claude API. Adding `"cache_control": {"type": "ephemeral"}` at the top level of the request reproduces the pattern of a breakpoint on the latest turn, and the code tracks no markers.

Explicit breakpoints, meaning `cache_control` markers on content blocks, are the right tool in five situations:

- The prompt ends in content unique to each request.
- Sections of the prompt change at different frequencies.
- One block needs a 1-hour TTL and another a 5-minute TTL.
- A single turn appends more than 20 positions.
- The model or platform lacks automatic caching.

If none of these describes the wine advisor, the single top-level field is enough.